Lucía's team deliberately lets its Claude Code self-hosted runners reach Anthropic's API without going through the proxy. Her network test now prints `FAIL Anthropic API connects`, although that connection is intended.

The test is `egress-check.sh`, the egress check script for runners behind the self-hosted Agent Proxy, which is in public beta. With `DIRECT_API_OPEN=no`, the template's value, it checks that port 443 is blocked on `API_IP`, the Anthropic API's address.

Because her team opened direct API access, Lucía sets `DIRECT_API_OPEN=yes`. The script then requests the models endpoint at `API_IP` and passes only on a 401:

```bash
code=$(curl -s --noproxy '*' -m 10 -o /dev/null -w '%{http_code}' \
  --resolve "api.anthropic.com:443:$API_IP" https://api.anthropic.com/v1/models)
```

The value `yes` is only for runners where direct API access was opened. In Kubernetes, the throwaway test pod also needs the `direct-api` label in that case.